**Which field on the compaction response tells me whether the thinking in my remaining turns is still good? I can't find one.**

There isn't one. The Claude API's compaction response (beta, header `compact-2026-09-04`) says nothing about whether thinking in kept turns, the turns that follow the compaction block, remains valid on models with preserved thinking.

The answer arrives one request later, on the first call after you swap the block into your history. In a test, set `thinking.block_binding.prefix_mismatch_behavior` to `"error"` on that call, which also needs the `thinking-binding-controls-2026-08-01` beta header. A 200 response with an empty `input_transformations` array shows the thinking held. A 400 error saying the block is bound to a different conversation shows that a block failed.